**Q: Our Claude Approvals policy has a condition on Code Review's result. If Code Review skips PR Steward's pushes, what does the Approvals check do with no fresh review?**

There is more than one possible outcome when the **Skip reviews of Steward's own pushes** switch causes a skip. For example, Claude Approvals can count an earlier review's result, such as one that your policy's `reuse` key keeps. The **Claude Approvals** check can then pass on commits that Code Review skipped. Approvals can also start a billed review itself, or it can fail the **Claude Approvals** check.

If the check fails, give the policy a new result by commenting:

```text
@claude review
```

Before skipping these reviews, check whether your policy allows merges without human review.